Enabling Enterprise Frontier Safeguards (EFS) for a workspace on Claude Platform on AWS also gets you a record whenever a person at Anthropic views covered data. Attaching a customer-managed key to the workspace has the same result. With EFS or Enterprise Data Controls (beta on Claude Platform), either action takes effect automatically and workspace by workspace, and switching the records off isn't possible. This record keeping is called Access Transparency.